**Timeline: the later steps of the Legal Builder Hub cold-start interview**

The command `/legal-builder-hub:cold-start-interview`, from the anthropics/claude-for-legal repository, starts an interview that ends in a recommended starter pack of community legal skills. By the time the steps below begin, the interview has covered the allowlist of trusted skill sources and the deployment context (personal, firm-internal or product-embedding). The skill's instructions then take Claude through this sequence.

1. **Freshness question.** Before any of the five profile questions, Claude asks how long bundled reference material, meaning regulations, statutes or procedural templates shipped inside a community skill, should be trusted until the user gets a reminder to check that it is still current.
2. **Recording the thresholds.** The answer goes into a `## Freshness reminders` section of the practice profile. That section sits after `## Sources I trust` and before `## Installed starter pack`. If the user says "use defaults," the default table is written unchanged, and if the user gave tighter numbers, those take the place of the defaults.
3. **Five profile questions.** Claude asks about practice area, industry, team size, the task the user does most (contract review, compliance, launch reviews, deal support and brief writing are the examples) and tooling comfort.
4. **Policy note offer.** This step applies only if the user didn't upload a registry list. Claude offers to write the watched registries and update preferences up as a standalone note, so that teammates or a new builder can see which sources are trusted and how updates should be handled.
5. **Recommendation.** Claude maps the profile to registry skills and shows the SKILL.md description of each recommended skill. The user picks, and the instruction is to install nothing without a yes.